The `config` object in the Comprehensive Network Diagnostic Pattern, an example from the Zoom plugin in Anthropic's knowledge-work-plugins repository, holds three settings for a Zoom Probe SDK network diagnostic. It sets `probeDuration` to `120 * 1000`, `connectTimeout` to `20 * 1000` and `domain` to `"zoom.us"`. The example passes the object as the third argument of `prober.startToDiagnose`.

```javascript
const config = {
  probeDuration: 120 * 1000,
  connectTimeout: 20 * 1000,
  domain: "zoom.us",
};
```